To understand why a particular set of ServiceNow tools is available in Claude, a user can check who provisioned the connection for the organization. If the ServiceNow admin did, the tools on offer follow the configuration that admin chose. This condition is stated in the Claude marketplace listing for the ServiceNow connector.